Web data gathered in Claude Code can come back as structured data that fits a custom schema, and it can also come back as screenshots, links, HTML or markdown. All five output formats are named in the marketplace listing for one plugin that scrapes, crawls, maps and searches the web. That plugin is Firecrawl.